**Doubled backslashes in skills and instructions on Windows**

Windows users of Claude Code have a reason to review their skills and instructions for any command containing two consecutive backslashes, as in `\\`. The reason is a change released on December 8, 2026, in version 2.1.340, which applied to Windows. That release altered backslash handling in Bash commands so that it matches the handling in Git Bash.